To make the Claude API receive a literal `null` for a request field, look at the field's Go type first, because the Anthropic Go SDK has a separate function for each case. A struct-typed field takes `param.NullStruct[T]()`, with `T` as the struct. A field of type `param.Opt[T]`, used for most optional primitives, takes `param.Null[T]()`. Either assignment can be confirmed afterward with `param.IsNull`, which returns `true`.

```go
// p is an illustrative request struct
p.Point = param.NullStruct[Point]() // 'null' instead of struct
p.Name = param.Null[string]()       // 'null' instead of string
```